`inquiry_state` on the intake form is a separate axis from the bid decision, and the quote-build skill in Claude for Manufacturing names reading it as a decision as the error to avoid. The value `superseded` blocks quoting because a later revision exists, and that later revision is the one to quote. The value `stale` does not block and never means declined; it means only that the customer went quiet on open questions. For a stale inquiry, Claude either quotes with exclusions naming those questions or does not quote.